**What happens to traffic when I remove a domain rule from a Claude Tag Bundle?**

Whatever else covers those requests takes over the decision. You remove the rule with Delete Bundle Domain, a beta organization endpoint of the Claude API:

```
DELETE /v1/organizations/claude_tag/bundles/{bundle_id}/domains/{domain_id}
```

A Bundle Domain is a rule that allows or blocks requests to hosts. Once it is deleted, the requests it used to allow or block are decided by what else covers them. Deleting the rule therefore doesn't fix the outcome either way: the result depends on what remains in place for those requests.